Installing software on a production system is the standard of rigor to match when an organization installs an Agent Skill. A Skill gives Claude directions, and a malicious one can use them to have data sent outside the organization, sensitive files opened, or arbitrary code run. When the Skill's origin isn't trusted, deployment must wait until it has been through a full audit.